# Preflight gates for `helm upgrade` on self-hosted Claude Managed Agents

Clear these four gates before the maintenance window for an upgrade to 0.20.0 on Kubernetes.

**Gate 1: the backup tools are the right versions.** The machine that runs the upgrade needs `age`, the encryption tool that the backup commands call, at version 1.4.0 or later. It also needs `pg_dump` at the same major version as the database server, which is 16 or later. A different major version can cause a restore to fail.

**Gate 2: `pg_dump` reaches the database.** Test the connection ahead of time. A default install keeps the database password in the `cma-server-db` Secret.

**Gate 3: every copied values file is updated.** The copies are the server values file, `cma-server-values.yaml`, and each sandbox values file, such as `cma-values.yaml`, in the new archive's top directory. Each one needs this line at the top level:

```yaml
release: 0.20.0
```

`helm upgrade` fails if a copy lacks it. Next, search the copies for `image.tag`, `image.reference` and `image.references`, and point any that are set to the new images. This second error is harder to notice, because the old images keep running even if Helm reports success.

**Gate 4: customizations are accounted for.** Four features add the "Customized deployments" steps of Anthropic's upgrade procedure to a Kubernetes upgrade:

- the egress gateway
- your own sandbox image
- the Files API
- a separate database role for migrations

The list for Docker Compose differs. There, the extra steps apply to agent identity and to a separate database role for migrations.